A backend developer named Tomás has collected three wishes for his code-review agent. It should use certain tools without stopping for approval, it should save edits on its own, and it should follow his team's style. He is hunting for three separate places to configure them.

The Claude Agent SDK keeps all three on a single options object. In Python that object is `ClaudeAgentOptions(...)`, and in TypeScript it is the `options` object passed to `query`. Pre-approved tools, the permission mode and the system prompt are fields that sit side by side:

```python
options = ClaudeAgentOptions(
    allowed_tools=["Read", "Glob"],
    permission_mode="acceptEdits",
    system_prompt="You are a senior Python developer. Always follow PEP 8 style guidelines.",
)
```

Tomás should remember that `allowed_tools` pre-approves the listed tools without removing the rest. The agent can still call other tools, subject to the permission mode.